**`GET /v1/organizations/plugins/{plugin_id}/installation_settings` when withholding a plugin**

This Claude Enterprise Plugins API endpoint lists who can use an organization-owned plugin, including the group settings that must be handled to withhold it reversibly. First set the organization-wide setting to `not_available`. Then remove each listed group setting or change it to `not_available`, because a group's setting overrides the organization-wide value for that group's members. Issue the writes sequentially, never in parallel. A plugin that is already in a Claude Tag Bundle keeps loading there after these steps.